Summarizing case law, checking regulatory compliance, drafting and creating documents, researching the law and analyzing precedent, and holding a conversation based on documents are all tasks that one South Korean legal assistant handles with Claude. Anthropic's customer case study names these five as the key aspects of legal work streamlined by SuperLawyer, the product of Law&Company.